Podcast scripts generated for a language-learning show should halt when the host either closes the episode or hands over to a sponsor break, and the production software needs to know which happened. Searching the text by hand is unnecessary. The Claude API's Messages endpoint accepts custom strings in `stop_sequences`. When Claude encounters one, the response has `stop_reason: "stop_sequence"`, and the separate `stop_sequence` field names the string that fired.

```python
import anthropic

client = anthropic.Anthropic()
response = client.messages.create(
    model="claude-opus-5-6",
    max_tokens=1024,
    stop_sequences=["END", "STOP"],
    messages=[{"role": "user", "content": "Write the segment. Say STOP for a break or END to close."}],
)
if response.stop_reason == "stop_sequence":
    print(response.stop_sequence)
```

In this Python example, the software queues the sponsor audio when the printed value is `STOP` and the outro when it is `END`.